**403 or 503 failures on proxied self-hosted sessions**

A 403 or a 503 is how requests fail when an organization's compliance settings rule out the proxy in front of its self-hosted Claude Code sessions. If you see these status codes, check whether your organization has HIPAA enabled, customer-managed encryption keys (CMEK), or FERPA settings, since none of these is compatible with the self-hosted Agent Proxy, a public beta feature. Your Anthropic account team is the contact when compliance settings are the cause.